**I keep seeing ngrok in the Claude marketplace. I assumed it only handled traffic for services on one particular cloud. Is that right?**

No, the ngrok listing in the Claude marketplace describes no such limit. It calls ngrok "developer infrastructure that routes and secures traffic to your apps, APIs, and AI models." The listing goes on to say that ngrok manages connectivity between all of the tools and platforms a developer uses to put services online, "no matter where they're deployed or what network they're on." By that description, neither the place a service is deployed nor the network it sits on restricts what ngrok connects, and AI models count as traffic destinations alongside apps and APIs.